**Q: The fix for our bug just shipped. A teammate says the /kb-article guidance is to leave the known issue article up for 30 days after that. Is she right?**

She is. The `/kb-article` skill in Anthropic's customer-support plugin says a resolved known issue article should stay live for 30 days, for customers who are still searching the old symptoms. A known issue article documents a known bug or limitation with a workaround. When the fix ships, the skill says to update the article and mark it as resolved. It also says to keep the status current, and gives the reason that "nothing erodes trust faster than a stale known issue article".